**HIPAA readiness is switched on for our organization. Does that block EFS?**

Yes. Enterprise Frontier Safeguards (EFS, in beta) isn't available to an organization that has HIPAA readiness turned on.

Related limits apply beyond that setting. On Claude Platform, accepting the terms opens EFS only to organizations that don't process protected health information (PHI), and holding a Business Associate Agreement (BAA) with Anthropic makes no difference to that rule. For a company with a BAA, EFS is also not currently available on Claude Models on Google Cloud (Google managed) or on Amazon Bedrock.